**Why misspellings go unmarked in Claude Desktop on 3P**

Misspelled words aren't underlined in Claude Desktop on third-party (3P) when the app has no dictionary for the language being typed. One cause is a setting that stops the app from downloading spellcheck dictionaries. It applies on Linux, and from version 20.24353.0 it also applies on Windows, though there only to languages that Windows is unable to check on its own. That setting is the managed-configuration key `disableNonessentialServices` with the value `true`; its default is `false`.